High freedom is the degree of freedom in which an Agent Skill guides Claude with text-based instructions. It fits when multiple approaches are valid, when decisions depend on context, and when heuristics guide the approach. A code review process is an example:

```markdown
## Code review process

1. Analyze the code structure and organization
2. Check for potential bugs or edge cases
3. Suggest improvements for readability and maintainability
4. Verify adherence to project conventions
```

The steps state what to examine and contain no script to run.